**`client.beta.organization.external_keys` (CMEK)**

`external_keys` is the Claude Admin API resource for customer-managed encryption keys (CMEK). `create()` registers a key, `validate()` checks it by ID, and `workspaces.update()` then attaches it to a workspace through `external_key_id`. In the Anthropic Python SDK, releases from August 26, 2026 on:

```python
key = client.beta.organization.external_keys.create(
    display_name="prod-key", geo="us",
    provider_config={"type": "aws", "kms_arn": "arn:aws:kms:..."},
)
client.beta.organization.external_keys.validate(key.id)
client.beta.organization.workspaces.update("wrkspc_...", external_key_id=key.id)
```

Claude Platform on AWS differs, with another client and no validate step.